**`allow_large` on the TypeScript Agent SDK's `Read` tool**

`allow_large` is an optional boolean in `FileReadInput`, the input type of the `Read` tool that reads local files. It lets Claude read a text file past the usual size limits, provided the session's context window has room for it. The field requires Agent SDK v0.3.296 or later, the release that bundles Claude Code v2.1.296.

```typescript
const input: FileReadInput = {
  file_path: "server.log",
  allow_large: true,
};
```